A seasonal events company returns to work in spring and finds that its Claude Team plan access is no longer active. The project coordinator wants the team working in Claude again before the first client pitch and wonders whether someone has to write to Anthropic to arrange it.

The organization can resubscribe by itself. An organization owner navigates to Organization settings > Billing and resubscribes for Team plan access there. Since the coordinator isn't an owner, her next step is to ask the person who holds that role.

The same Billing page is where an Owner updates the payment method, which helps if the company's card changed over the winter. The Team plan accepts credit, debit, or prepaid cards, and does not accept other forms of payment such as ACH bank transfers at this time.